Health Data Avatar (HDA) provides Claude with two tools. The first named on its Claude marketplace listing is `get_files_manifest`, and the second is `get_file_transcript`. HDA is a plugin that connects Claude to a user's complete longitudinal health history, and these two names make up the entire list under the Tools heading of its listing.